The trial is over at Lindiwe's design agency, and she wants Claude to stop replying to comments and reviewing pull requests on the agency's website repository. A teammate set it up weeks ago using `/install-github-app`, and she isn't sure what keeps it running.

What triggers the Claude Code GitHub Action, the integration that runs Claude Code on GitHub, is the repository's workflow files. Lindiwe opens `.github/workflows/` and deletes every workflow that uses `anthropics/claude-code-action`. Once they are gone, the action no longer runs.

Because her teammate used quick setup, the files have predictable names. She looks for `claude.yml`, and also for `claude-code-review.yml`, which exists if the review workflow was selected during setup. A complete uninstall also covers the authentication secret and, if no other Claude feature uses it, the Claude GitHub App.